**Front-end dev here, handed a ticket that says only "add the Linked billing button." What's it actually called, and is there markup for it?**

Its name is "Link your Claude organization". Anthropic documents four things for this button: the HTML, the CSS, the colors, and the logo. You'll find them at https://platform.claude.com/docs/en/manage-claude/oauth-apps/buttons#linked-billing.

Some background for the ticket: Linked billing lets a customer approve your app so that their Claude organization pays for the Claude API requests you bill to it. The customer gives that approval on Anthropic's approval page at `auth.claude.com`, not inside your product. The feature is part of Claude Platform OAuth, a Beta Service whose endpoints, parameters, and behavior can change during the beta and which might not be suitable for production use.